Sofia has a prototype study helper for nursing students, built by pasting together snippets from forums. She judges its quality by eye, it cannot look anything up, and she wants to know what a proper course would have her do. In the Claude Academy course "Claude on Google Cloud", which covers using Claude models on Google Cloud, learners implement core API features such as streaming and tool use. They also build systematic prompt evaluation pipelines, come to understand retrieval augmented generation (RAG) systems, and investigate agent architectures. For Sofia, the evaluation pipelines address her eyeball testing, and the tool use and RAG material address the helper's inability to reach outside functions and data.